**`not_found_error` in the Files API**

`not_found_error` is the error type in the Files API's 404 "file not found" response. It is returned when the `file_id`, the identifier assigned to a file, doesn't exist or when the caller has no access to that file. The body has a top-level `"type": "error"`, an `error` object with a type and message, and a `request_id`:

```json
{
  "type": "error",
  "error": {
    "type": "not_found_error",
    "message": "File `file_011CNha8iCJcU1wXNR6q4V8w` not found."
  },
  "request_id": "req_011CQFYcrRp7mCHLDsAYT8Qt"
}
```